Launch weekend for an escape room's hint generator brought three separate failures: a mistyped key on one tablet, a malformed request from a new room's script, and too many calls when all rooms were full. The developer wants each handled on its own terms.

The Claude TypeScript SDK gives each case its own exception class. An invalid API key is thrown as `Anthropic.AuthenticationError`, a bad request as `Anthropic.BadRequestError`, and rate limiting as `Anthropic.RateLimitError`, where the response is to retry later.

```typescript
try {
  await client.messages.create({
    model: "claude-opus-5-6",
    max_tokens: 16000,
    messages: [{ role: "user", content: "Give a gentle hint for the clock puzzle." }],
  });
} catch (error) {
  if (error instanceof Anthropic.AuthenticationError) {
    console.error("Invalid API key");
  } else if (error instanceof Anthropic.BadRequestError) {
    console.error("Bad request:", error.message);
  } else if (error instanceof Anthropic.RateLimitError) {
    console.error("Rate limited - retry later");
  }
}
```

All three extend `Anthropic.APIError`, so a check for that base class belongs after them.